A student trimming a long agent prompt asks which instructions could be handled by code instead of by asking the model nicely. The support-desk example plan in anthropics/single-agent-loop-kit, from an audit dated 2026-10-08, suggests two candidates.

The account prompt says "never print a full street address" (`account.md:4`, repeated in `router.md:20`). The plan classes this as an output rule and says to consider having the tool return a masked address so it cannot leak. The diagnostics prompt says "WARN lines are informational, ERR lines matter" (`diagnostics.md:3-4`). The plan classes this as a filter rule that could live in the log tool. Both are suggestions, and masking the address in `get_account` output was left as an open question for owners.